A developer looking for the signing credentials of a Zoom iOS Meeting SDK app goes to Zoom Marketplace -> Meeting SDK app -> App Credentials. According to the partner-built Zoom plugin in anthropics/knowledge-work-plugins, that location supplies two values, neither of them optional. One identifies the app for SDK signing and is stored as `ZOOM_SDK_KEY`. The other is the signing secret used on the server, stored as `ZOOM_SDK_SECRET`, and the plugin's notes say that secrets are to be kept server-side only.